**`ActionsManager.loadAllTemplates()`**

`loadAllTemplates()` is the async method that fills the template map of `ActionsManager`, the TypeScript action runner in the email-agent demo of anthropics/claude-agent-sdk-demos (Actions Specification v2). A template is a file that exports a `config` and a `handler` for a one-click action. The method first clears the map, then reads the actions directory and loads each file whose name ends in `.ts` and does not begin with `_`. It resolves to an array of the loaded template configs.

```typescript
for (const file of files) {
  if (file.endsWith(".ts") && !file.startsWith("_")) {
    await this.loadTemplate(file);
  }
}
```